Halfway through the Monday batch, drafts stop appearing in the mailbox of a sole in-house lawyer at a biotech startup. He wonders whether the tool will try again by itself and whether the remaining cases were lost.

The `/oc-status` skill in the litigation-legal plugin of Anthropic's claude-for-legal repository does not retry failures. The skill drafts weekly status emails to outside counsel as markdown files and, when the Gmail draft-creation MCP integration is authenticated, as Gmail drafts too. If Gmail draft creation fails mid-run, the skill logs the failure and continues with markdown. The remaining matters still get their files at:

`~/.claude/plugins/config/claude-for-legal/litigation-legal/oc-status/[YYYY-MM-DD]/[slug].md`

Here `[slug]` is the matter's short name. Any retry is his to start: he fixes the authentication and then runs the skill again. He can also work from the markdown drafts and send manually after review.